A restaurant group's inventory agent posts low-stock alerts to Slack. While storing the manager's login, the Java developer looks for a `clientSecret` setter alongside the renewal details and isn't sure where the secret belongs.

In Claude Managed Agents (beta), an MCP OAuth credential in a vault carries its refresh settings in `BetaManagedAgentsMcpOAuthRefreshParams`. The builder takes the `tokenEndpoint`, the `clientId`, the `scope` and the `refreshToken`. The client secret goes in through `clientSecretPostTokenEndpointAuth(...)`:

```java
var refreshSettings = BetaManagedAgentsMcpOAuthRefreshParams.builder()
    .tokenEndpoint("https://slack.com/api/oauth.v2.access")
    .clientId("1234567890.0987654321")
    .scope("channels:read chat:write")
    .refreshToken("xoxe-1-...")
    .clientSecretPostTokenEndpointAuth("abc123...")
    .build();
```

Both scopes sit in one string, separated by a space. This object is passed to `.refresh(...)` on `BetaManagedAgentsMcpOAuthCreateParams`. It is the class for creating a credential; updating one later uses `BetaManagedAgentsMcpOAuthRefreshUpdateParams`.